**Worked Example: Three Agent Actions and What Cyera Agent Guardian Is Said to Do**

Consider a company whose agents work in Claude environments and that has bought Cyera Agent Guardian, a security product from Cyera offered on the Claude Marketplace. This example is hypothetical, and the behavior it applies comes from Cyera's own claims about the product.

*Setup.* Agent Guardian runs against the company's own repositories, prompts and workstations. Cyera's reasoning is that protection then rests on the data and access of this specific company. Across its Claude environments, the product is said to form an active control layer, with continuous visibility, governance and control wherever an interaction takes place. That coverage, according to Cyera, extends to data at rest, data in motion and data in use.

*Action one.* An agent issues a command that falls outside company policy. Out-of-policy commands are the first category that Cyera says it intercepts.

*Action two.* Another agent tries to change a database without approval. Unapproved database modifications are the second category that Cyera names.

*Action three.* A third agent begins an external transfer that no one has authorized. Unauthorized external transfers complete the list.

*Timing.* In all three cases the claimed point of interception is the same. Cyera says these actions are caught at execution, before they can cause harm. The company groups the three under one heading on its marketplace page: "Stop Agents from Executing Destructive Actions."